**Q: I know to keep secrets out of stderr in my `spawn-runner` script. Is echoing a token to stdout fine for debugging?**

It isn't. In a Claude Code self-hosted environment, a public beta feature on Team and Enterprise plans, the `spawn-runner` hook is the script that the orchestrator runs once per spawn request to submit a workload for an on-demand runner. Both of the hook's streams, stdout as well as stderr, appear in the orchestrator's log. Keep secrets out of both. That includes the contents of the work-order file at `CLAUDE_RUNNER_WORK_ORDER_FILE`, which holds the signed JWT the new runner registers with and shouldn't be logged.